**Q: Say there are no past records to look through. I figured the claude-for-manufacturing plugin would then count the supplier defect as the first time it happened. Isn't that the sensible default?**

The plugin's supplier-caused flag contract rules that out. The `recurrence` field has separate enum values for the two cases, `first_occurrence` and `no_searchable_history`. When a flag from `root-cause-capa` arrives with the second value, the consuming skill `supplier-quote-request` degrades, meaning it continues with a stated limitation, and says that history could not be searched. The contract's instruction for this value is "Never read as a first occurrence".

```yaml
recurrence: no_searchable_history
```